**A note for infrastructure engineers meeting Claude Tag for the first time**

You already treat configuration as code, and the Claude Tag API lets you extend that habit to Claude in Slack. Claude Tag is the product being managed: when someone mentions Claude in a channel, Claude replies in the thread as a teammate would. The API is in beta and is available to Claude Enterprise organizations only.

Two surfaces are under your control. The first is settings for Slack channels and workspaces, which you can change and audit. The second is what Claude can access in those places.

Access is organized around the Claude Tag Bundle, which puts access to your tools under a name. You attach a Bundle to a channel or to a workspace. The API also edits these parts of a Bundle:

- instructions
- GitHub repositories
- loaded plugins
- service credentials
- allowed or blocked domains

Several intended uses will look familiar: managing Claude Tag with Terraform, keeping its configuration in version control, and scripting the tools that a channel receives. The API suits governance work too, such as allowing Claude only in approved channels and auditing settings.

Your pipeline needs an Enterprise Admin API key, which the organization's primary owner creates. Match the scopes to the job:

| Job | Scopes |
|---|---|
| Audit that only reads | `read:claude_tag` |
| Step that makes changes | `read:claude_tag` and `write:claude_tag` |

All requests must send `experimental-claude-tag-2026-10-21` in the beta header. The SDK and the `ant` CLI include it automatically, while a pipeline step that builds HTTP requests directly has to add it.